**Halfway through a long session I learn something the agent should treat as system-level guidance. How do I edit the system prompt?**

The configured prompt can't be edited, but you can add to the context. In Claude Managed Agents (beta), the agent's configured `system` field is fixed for the lifetime of a session. The same holds for its model configuration, including the `inference_geo` pin that sets the inference geo.

What remains open is appending: send a `system.message` event between turns, and the session gains that system-level context while the original `system` value stays in place. When you need a wholly different prompt, model, or `inference_geo`, supply it at creation through `agent_with_overrides`, the form that replaces parts of the agent's configuration for a single session.